Kwame runs a dashboard for a consulting firm and wants to see which Claude model each consultant uses. His rows arrive with token totals, but the model column is null everywhere.

That is expected in the Claude API's Get Per-User Token Usage endpoint, a legacy Claude Enterprise report that needs a `read:analytics` key. Six dimension fields stay null unless named in `group_by[]`: `model` (such as `claude-opus-5-5`), `product` (`chat`), `context_window` (`0-200k`), `inference_geo` (`global`), `speed` (`fast`) and `rbac_group_id` (`rbac_group_012rppKaSVsmTo6NqRDXQXNF`).

```bash
curl -G https://api.anthropic.com/v1/organizations/analytics/user_usage_report \
    -H "Authorization: Bearer $ANTHROPIC_API_KEY" \
    -d 'starting_at=2026-09-01T00:00:00Z' \
    -d 'group_by[]=model'
```

Grouping can split one user across several rows. Even when grouped, `model` can be null for usage not attributed to a specific model, such as code execution. With `rbac_group_id`, a user in several groups counts fully in each, so those rows overlap. New integrations should use `GET /v1/organizations/analytics/usage`.